How long does an agent session's transcript last? With Claude Managed Agents (beta), it remains until the developer deletes it, since sessions are stateful resources. On the related question of data retention arrangements, the feature is classed as not eligible for zero data retention, abbreviated ZDR. Only one case falls outside that classification: Managed Agents that are self-hosted and covered by Legacy ZDR.